A public project on gitlab.com can't serve as the marketplace project for a Claude organization plugin marketplace, since gitlab.com projects must be set to private or internal. On a self-managed GitLab instance that restriction doesn't apply, and every visibility level is accepted. In both cases, an Owner or Primary Owner of the Team or Enterprise organization is the one who must add the GitLab configuration. GitLab support for marketplace sync is in beta.